Path A in the StockPilot workshop's `forecasting` skill is the route where the agent computes the demand forecast itself, as a plain rolling mean. The skill permits it only when all four of these conditions hold: the forecast horizon is 14 days or less; the product's `is_seasonal` flag is 0; the product's `promo_next_month` flag is 0; and the task does not mention a promo, holiday or trend change. If even one of them fails, Path A is not the path to use.